The `openURL` command is described as deprecated in the virtual-agent iOS troubleshooting guide of the Zoom plugin, a partner-built Claude plugin in Anthropic's knowledge-work-plugins repository. Under the heading "Deprecated `openURL` Command Drift", the guide says to treat opening a URL by command as a fallback. What it prefers for a Zoom Virtual Agent iOS integration is DOM links and `window.open`, combined with delegate-driven routing.